**Q: We already have a Zoom Video SDK key. Can't we just reuse it on Zoom For Government?**

No. According to the framework-integrations guide in the Zoom plugin for Claude (anthropics/knowledge-work-plugins), using the Video SDK with Zoom For Government, abbreviated ZFG, requires a separate SDK key. That key comes from marketplace.zoomgov.com (https://marketplace.zoomgov.com/). The guide states this requirement before giving its two setup options for ZFG, which are installing the ZFG-specific version of the `@zoom/videosdk` package or initializing the client with a custom web endpoint.